**Q: An interactive Claude Code session loses web search for good after 200 searches, right?**

That was the old behavior, and Claude Code 2.1.290 replaced it. The interactive session's WebSearch budget used to end after 200 calls. As of 2.1.290 it refills over time, at 100 calls per hour.

The rate is adjustable through `CLAUDE_CODE_WEB_SEARCH_REFILLS_PER_HOUR`. Give it a number to set the refill rate, or set it to 0 to turn it off:

```bash
CLAUDE_CODE_WEB_SEARCH_REFILLS_PER_HOUR=0 claude
```

The changelog describes this change for the interactive session specifically.